Tool names covering indicators (`get_indicator`, `get_indicator_preview`, `delete_indicator`), scan alerts (`create_scan_alert`, `delete_scan_alert`) and context (`filter_by_context`, `get_context_trades`) all appear in the listing of one Claude marketplace plugin. The same list also holds `analyze_conditions`, `get_candles`, `get_notification_channels`, `cancel_portfolio_sweep` and `describe_capabilities`. The plugin with these tools is TextToQuant, which backtests trading strategies written in plain English and returns graded reports.